**Q: I'm new to Claude Code on my company's subscription plan and just ran into the session limit with a deadline coming. Is waiting my only choice?**

Waiting is one route, but there's another. At the Claude Code prompt, run:

```text
/usage-credits
```

The command lets you manage or request usage credits, and it's relevant after either "You've hit your session limit" or "You've hit your weekly limit". Both messages mean your seat's usage window on the subscription plan is used up, and they show the reset time. Don't spend effort on `/model` in this case, since the window covers all models. Usage credits can themselves be subject to spend limits that your admin sets.